**Q: I assumed cache diagnostics on the Claude API would be beta-only. Do I have to move my C# code to `client.Beta.Messages` to turn it on?**

Leave your code where it is. Cache diagnostics is non-beta in the Claude C# SDK, which means it works through `client.Messages.*` with types from `Anthropic.Models.Messages`.

You configure it through the `Diagnostics` property, filling in `PreviousMessageID`. In this fragment, `previousId` is your own variable holding the previous message's id:

```csharp
Diagnostics = new() { PreviousMessageID = previousId }
```

Two related types to know when writing this feature are `CacheControlEphemeral` and `ContentBlockParam`. Neither carries a `Beta` prefix, consistent with the non-beta path. Note the spelling of `PreviousMessageID`, which ends in uppercase `ID`.